The same shipment appears in the ERP and in the planning export, and after both times are converted to one zone a logistics coordinator sees they still differ by several minutes. She asks whether someone picked the wrong timezone. The offset self-check in the Claude for Manufacturing plugin's `onboarding` skill, which compares one event's timestamps across two systems, points elsewhere. Under the plugin's `time-config.md` file, a skew of minutes, not hours, indicates genuine clock drift on a machine or server. Timezone mistakes are the reading for whole-hour offsets. The file calls minute-level drift a real finding, and the prescribed action is to report it to the plant's IT.